**Q: Which event tells me a workflow run is over and how it went?**

Watch for `workflow_run.status_ended`. In Claude Managed Agents (beta), a workflow run is one execution of a program that an agent writes to run many agents, and this is always the last of that run's `workflow_run.*` events. Its `result` field reports how the run ended:

```json
{
  "type": "workflow_run.status_ended",
  "id": "sevt_01ghi...",
  "workflow_run_id": "wrun_01J8XkN5uT3vHpLqRfWdY2",
  "result": { "type": "completed" },
  "processed_at": "2026-10-09T14:09:12Z"
}
```

Match it to the run you're tracking by `workflow_run_id`. A `completed` result means that the workflow finished running. It doesn't say whether the work passed, and work on individual threads can still have failed. The other result types are `stopped` and `error`.